The signup script of a homework-feedback tool for tutoring franchises has grown a lookup table. For each new franchise it finds the matching workspace, swaps credentials, and only then registers the customer. The table keeps drifting out of date.

That table isn't needed for registration. When a company offers Enterprise Frontier Safeguards (EFS) on Claude Platform, its onboarding calls, which are the user profile and eligibility list calls, work with a credential for any workspace in the organization that carries customers' traffic. One credential from that organization can serve the whole script: CLI sign-in when a developer runs it on their own machine, or a Workload Identity Federation token with the `workspace:developer` scope when it runs as a workload.

Messages API requests follow a different rule. Each one goes through the workspace its credential acts on, and the wrong workspace can succeed without EFS.